`BetaToolResultBlockParam.Content.ofString`, PHP's `(string)` cast and `json_encode`, and Ruby's `.to_s` and `JSON.generate` serve one job in the Claude API's beta tool runner: they turn a tool's result into text. The runner, which executes tools that Claude calls, makes a returned string into a single text content block, so a number or JSON object has to be encoded as a string first. Depending on the SDK's tool signature, a tool may alternatively return text, image or document content blocks.

```java
BetaToolResultBlockParam.Content.ofString(String.valueOf(input.a + input.b))
```

```php
run: fn (array $input): string => (string) ($input['a'] + $input['b']),
```

```ruby
(input.a + input.b).to_s
```